An alert built straight from a Claude Platform storage webhook event can state which customer-owned storage bucket is involved, but not why it failed or which workspaces use it. It also can't state when Anthropic's daily check ran, because the `created_at` value, possibly with fractional seconds, records when Anthropic first tried to send the event. The bucket's `estrg_` ID sits in `data.id` of `external_storage.failed` and `external_storage.recovered`, both part of organization webhooks (beta).